`vertex::Client` is the Anthropic Rust SDK's client for Claude Models on Google Cloud (Google managed), the offering that Google operates as part of Agent Platform. It comes from the `anthropic` crate when the crate's `vertex` feature is enabled. The install also adds `tokio` with the `macros` and `rt-multi-thread` features:

```bash
cargo add anthropic --features vertex
cargo add tokio --features macros,rt-multi-thread
```